**Questions and answers: the Claude desktop app across a mixed set of machines**

A team lead preparing to use Claude Code through the Code tab of the Claude desktop app has Macs, Windows PCs, and Linux workstations to cover.

*Do Intel Macs and Apple Silicon Macs need different installers?*
They share one. The macOS download is a universal build that covers both.

*Two developers have ARM64 Windows laptops. Is the ordinary Windows download enough?*
That depends on the Windows version. The standard download handles x64 processors, and ARM64 on Windows 11. A laptop with an ARM64 processor that runs Windows 10 needs the dedicated ARM64 installer.

*What about the Linux workstations?*
Claude for Linux is available as a beta. It is installed with apt or from a .deb package, for Ubuntu and Debian.

*One developer works on Windows with projects in WSL 2. Which setup fits?*
The Windows app can run the session in WSL. In the Code tab, the environment selector has a WSL option that places the session inside a WSL 2 distribution. Claude Code, tools, and git then execute on the Linux side and use native paths.

*Will the Mac and Linux users see the WSL option?*
WSL is a Windows choice. The other environments in the selector are Local, for a project folder on the computer itself; Cloud, for sessions that run in the cloud; and SSH, for a remote machine reached over an SSH connection that has been added beforehand.